`observability-fundamentals` is a skill in the Honeycomb plugin from the Claude plugin marketplace. Its subject is the first principles of observability. The topics it lists are wide events, high cardinality, the core analysis loop, the comparison of events vs metrics vs logs, and how instrumentation connects to debugging.